Recipe testers at a cooking app have spent months working with Claude in one Slack channel, and next week they switch to another. Their developer expects the history and extras to come along once Terraform points at the new channel.

They don't carry over. Changing `slack` on Claude Tag's `anthropic_beta_claude_tag_slack_channel` resource replaces it, and the new channel receives none of the old channel's sessions or memory. It also lacks configuration that Terraform doesn't show, such as the list of plugins. The old channel's removal from Claude Tag can't be undone.

Two tasks come before the apply. The developer opens the old channel in claude.ai and notes the configuration that's invisible to Terraform. Then he exports any transcripts the testers must keep; these name the channel by its agent ID. The Claude Tag API is in beta, for Claude Enterprise organizations only.